In Claude Code versions before v2.1.200, a silent microphone during voice dictation could look like a network problem, because it could be reported as a connection failure. That case now has its own wording, `No audio detected from microphone`. When the connection itself fails and your recording doesn't make it to the transcription service, the steps are to check the network and retry, and the message Claude Code displays is `Voice connection failed`.